# Worked example: auditing an agent's skills and MCP tools for self-hosted Claude Managed Agents 0.20.0

A developer maintains a release-notes agent on self-hosted Claude Managed Agents 0.18.0 and audits it before the upgrade to 0.20.0. The setup looks like this:

| Part | Current state |
| --- | --- |
| Agent | Has a skill whose `name` is `changelog` |
| Subagent | Has a different skill whose `name` is also `changelog` |
| MCP servers | An issue tracker and a wiki, with every tool enabled |
| Sessions | Use a Git repository with many committers |

**Finding 1: the duplicate name.** On 0.20.0, a session can't be created when an agent and its subagents hold two different skills with the same `name`. The developer could remove one or rename one, and renames the subagent's skill to `changelog-draft`.

**Finding 2: too many MCP tools.** Each model request on 0.20.0 can carry up to 256 KiB more of the MCP tools' input schemas. That can cost more, and a request that overflows the context window ends the session. The agent needs only a few issue tracker tools, so the developer enables those alone.

**Finding 3: the cleanup script.** A script removes the wiki's MCP server from a session in one update and its toolset in a later one. On 0.20.0, both removals belong in the same update. Otherwise, the update returns a `400` error and the agent retains its access to the wiki. The developer merges the two updates.

**Finding 4: repository skills.** Release 0.20.0 tells agents to follow the skills in a repository's `.claude/skills` directory. A person who can commit there can thus influence what agents are told to follow, so the developer reviews the list of committers with the repository's owner.